`SDKERR_*` values are the global error codes of the Zoom Windows Meeting SDK. The list in the Zoom plugin's troubleshooting guide, written for SDK v6.7.2.26830, starts at 0 (`SDKERR_SUCCESS`) and ends at 31 (`SDKERR_NOT_IN_MEETING`). Its first failures are `SDKERR_NO_IMPL` (1), a feature that is currently not available; `SDKERR_WRONG_USEAGE` (2), incorrect usage of the feature; `SDKERR_INVALID_PARAMETER` (3), a wrong parameter; `SDKERR_MODULE_LOAD_FAILED` (4), a module that failed to load; `SDKERR_MEMORY_FAILED` (5), no memory allocated; and `SDKERR_SERVICE_FAILED` (6), an internal service error.